**Briefing: the Dataiku Headless plugin**

Dataiku Headless is a plugin made by Dataiku. It is listed in the Claude plugin marketplace at claude.com/marketplace/plugins/dataiku-headless, where it carries the label "Anthropic verified". Two companies therefore appear on the listing in different roles: Dataiku is named as the maker, and Anthropic is named in the verification mark.

The plugin's purpose is to connect an agent to Dataiku. The marketplace listing describes it in one sentence: "Connect your agent to Dataiku: inspect projects, datasets, recipes, ML, and agents with typed MCP tools, and drive Dataiku Cobuild to build project-level assets."

That description divides into two kinds of work.

The first is inspection. Through typed MCP (Model Context Protocol) tools, the connected agent can examine five things in Dataiku: projects, datasets, recipes, ML and agents. The word "agent" has two uses here. It refers to the user's own agent, which does the inspecting, and also to the agents that are among the things inspected.

The second is building. For this the agent drives Dataiku Cobuild, and the results are described as project-level assets. Cobuild is named only in connection with building, while the typed MCP tools are named in connection with inspection.